The `Dockerfile` of the self-hosted Docker demo in Anthropic's claude-quickstarts repository defines the image for per-session containers. Its base is `debian:12-slim`. On top of that it installs the `ant` CLI, pinned by `ARG ANT_VERSION` and fetched for the image's architecture, together with `rg`, `git`, `curl` and `jq`. The entrypoint is the worker, `ENTRYPOINT ant beta:worker run`. Users add whatever else their agents need.